"They're separate iframes, so they can't hear each other," Aisha tells her teammate. She is about to build a relay service just so the copies of her ticket-queue widget in a Claude chat can find out which one is newest.

No relay is needed for MCP App widgets. Claude serves all widget iframes from a single connector from the same sandbox origin on `*.claudemcpcontent.com`, and the iframe sandbox includes `allow-same-origin`. As a result, a `BroadcastChannel` opened in one instance reaches every other instance from the same connector in the current conversation. Each copy opens a channel with the same name, as in this TypeScript line:

```ts
const channel = new BroadcastChannel("my-app-cart-supersede");
```

One caveat applies to the reach of that channel: a fixed `ui.domain` can widen its scope, so Aisha should check whether her app sets one.